A schoolteacher wants a new credit card and has a dozen personal requirements. After three evenings of open browser tabs, he wonders whether a research tool that works in the background has ever shortened a chore like this.

Anthropic's customer story about Genspark reports one such case. A paying Genspark user spent a week with a traditional search engine comparing credit cards against a long list of personal criteria. The user then handed the same question to Genspark's asynchronous agent, which ran in the background for minutes instead of replying at once, and got the same conclusion in 15 minutes.

The teacher should read it as a single user's experience, from the period when Genspark had grown from AI search into background research. The agent didn't reach a different answer: it matched the week's conclusion in far less time.